**Q: I typed `/config crossSessionInbound=hold` in Claude Code and it was rejected. Other than editing a settings file by hand, how do I change this?**

Claude Code rejects the `/config crossSessionInbound=value` shorthand for this key. Run `/config` and pick the value in the row **Messages from your other sessions** instead. That row sets `crossSessionInbound`, which chooses whether the session accepts, holds or refuses messages from your other sessions, and Claude Code writes your selection to your user settings.

The row requires Claude Code v2.1.232 or later. It also doesn't appear while managed settings or the `--settings` flag sets the key, because a user-settings value wouldn't apply in that case.